Publishing & Trust is one of the in-scope areas of the MCP Registry Working Group, which maintains the official registry of Model Context Protocol (MCP) servers. The area includes the authentication flows, namely GitHub OAuth, GitHub OIDC, and DNS/HTTP verification. It also includes namespace ownership, tooling for moderation, and flagging driven by the community.